MCP tunnels aren't the way to connect a Model Context Protocol (MCP) server that is already reachable from the internet. A tunnel exists to give Claude a path to a private server, so a reachable server gets a direct connection through one of three options:

- the Messages API MCP connector
- the Claude Managed Agents MCP connector
- a custom connector in claude.ai

Keep tunnels (available in Claude Enterprise, in research preview on Claude Platform) for servers that can't have a public endpoint or networks that can't allow inbound traffic from Anthropic's IP addresses.